Agents you have already built in Claude Managed Agents (beta) can take part in a dynamic workflow, the phased multi-agent program an agent writes, once they are listed for it. As many as 20 can be named, written exactly as entries in `subagents.predefined_agents` would be. Within a `multiagent` block of type `multiagent_20261001`, the place for them is `workflows.predefined_agents`, where the dots below stand for the entries:

```text
workflows: {"type": "enabled", "predefined_agents": [...]}
```